One request in, one response out is the contract of server-side fallback, the Claude API beta enabled by `server-side-fallback-2026-07-01` plus the `fallbacks` field. After a safety classifier refuses the request on the requested model, the API runs further attempts on fallback models, up to three when `fallbacks` is a list, with one attempt for each entry. The caller still receives a single response. That response isn't guaranteed to be an answer: under `"default"` routing, which is one level deep, a refusal from the selected model is what gets returned.